**Questions a procurement lead asks before approving the Claude API**

*Can we test it before we commit?*
A company that is evaluating the Claude API for enterprise use can raise the subject of a trial with Anthropic sales through https://claude.com/contact-sales. Engineers cannot switch on a trial themselves, since the API has no self-serve trial.

*Must we put this on a corporate card?*
That depends on the kind of customer. Major credit cards are the accepted method for standard accounts. An enterprise customer can arrange to be invoiced or to pay by another method. All payments are in USD.

*Engineering mentions two discounts. Do we get only one of them?*
Both can apply at once. The Batch API is meant for tasks that are not time-sensitive, and prompt caching reduces the cost of context that repeats across requests. Their discounts stack, so a workload that uses the two together costs significantly less than the same work sent as standard API calls. The price of reading from the cache differs by model, so an estimate should use the rate for the model that the team has chosen.

*Does the stacking hold for every product?*
Claude Managed Agents is an exception. Its sessions are stateful and interactive, with no batch mode, so the Batch API discount does not apply to them. Prompt caching multipliers do apply to those sessions.

*Where do leftover pricing questions go?*
Send them to support@anthropic.com. The two contacts serve different requests: sales discusses an enterprise trial, while the support address takes additional questions about pricing.